**None of the existing MCP groups cover the topic my colleagues and I care about. How do we suggest starting one?**

Propose it on the MCP Contributor Discord (discord.gg/modelcontextprotocol), in the channel `#wg-ig-group-creation`. That is where a new Model Context Protocol group is proposed, whether you have a working group or an interest group in mind; "wg" and "ig" in the channel name stand for those two kinds.

Existing groups each have a channel named `#<name>-wg` or `#<name>-ig`, so scanning those names shows what is already there. Responses on the server are best-effort, and that applies to your proposal as well.